**The productivity plugin in knowledge-work-plugins**

The productivity plugin is one of the plugins in Anthropic's GitHub repository `anthropics/knowledge-work-plugins`. Its main target is Cowork, Anthropic's agentic desktop application, and it also works in Claude Code. The plugin has three parts: task management, workplace memory and a visual dashboard. Its README states the aim in these words: "Claude learns your people, projects, and terminology so it can act like a colleague, not a chatbot."